With the SDK client replaced, the maintainer of a meeting-room booking bot lists what remains: the message calls, a pinned model name, and a shell health check written with cURL.

In a move from Claude Models on Google Cloud (Google managed) to Claude Models on Google Cloud (Anthropic managed), Messages API calls made through the SDK stay as they are, with two exceptions. First, IDs of models earlier than Claude 4.6 swap the `@` before the snapshot date for a hyphen, so the bot's `claude-haiku-4-5@20251001` becomes `claude-haiku-4-5-20251001`. Second, every feature the code uses must be checked against the Anthropic managed offering's feature support.

The health check needs more work, because it has no client to swap. A cURL request requires changes to its URL, its headers, and its body.